**How does my machine even find out there's something to run? I'm setting up self-hosted sandboxes for Claude Managed Agents and can't see what triggers execution.**

Your machine asks. In a `self_hosted` environment you run a worker, the process that picks up work and executes tools, and that worker long-polls Anthropic's work queue: it opens a request outward and waits for work to come back on it.

All connectivity is outbound-only. Anthropic never dials into the network where your sandbox lives, so nothing on your side has to accept connections from Anthropic. The host needs to be able to reach Anthropic, and a worker has to be running. You can start one with `EnvironmentWorker.run()` in the SDK or with `ant beta:worker poll` on the command line.